In Marisol's editor extension, a dropdown lets people change how much the agent may do without asking. After she bumped a dependency, the TypeScript compiler rejected a variable typed `Promise<void>` that held the pending result of that switch.

The variable stores the promise from `Query.setPermissionMode()` in the Claude Agent SDK for TypeScript. Version 0.3.332 changed what this method resolves with: either `{ mode }`, the permission mode now in effect, or `undefined`. Code that holds its promise as `Promise<void>` no longer compiles.

Marisol removes the `Promise<void>` annotation and lets TypeScript infer the type. The new value also helps her dropdown: when the result is an object, she shows its `mode` as the current permission mode. She still handles the `undefined` case, in which no mode is reported.